# How to find each setting for a Zoom Video SDK iOS app

These steps follow the iOS environment variables reference in the `video-sdk` skill of the Zoom plugin, a partner-built Claude plugin in Anthropic's `knowledge-work-plugins` repository. The reference gives each variable a "Where to find" entry, and the entries point to Zoom Marketplace, to your backend and to your application.

1. **Collect the credentials from Zoom Marketplace.** Go to Zoom Marketplace -> Video SDK app -> App Credentials. There you find the value for `ZOOM_VIDEO_SDK_KEY`, which is required as part of the Video SDK app credential pair. The value for `ZOOM_VIDEO_SDK_SECRET` is in the same place, and that variable is required on the server only.

2. **Take the token endpoint from your backend config.** `VIDEO_SDK_TOKEN_ENDPOINT` is also required. It names the endpoint that the iOS app uses to fetch a token, and the reference gives its location as "Your backend config" instead of a Zoom Marketplace page.

3. **Let your application workflow generate the session name.** `VIDEO_SDK_SESSION_NAME` is marked as a runtime value. It carries the session/topic identifier, and the reference lists it as "Generated by application workflow".

4. **Derive the display name from the app's identity or profile.** `VIDEO_SDK_USER_NAME` is the second runtime value. It carries the session display name, and the reference lists it as "Derived from app identity/profile".

Steps 1 and 2 cover the variables marked required, which you look up in Zoom Marketplace or in your backend config. Steps 3 and 4 cover the variables marked runtime, which come from your application.